# Worked example: reading the messages of an unattended TypeScript Agent SDK run

A nightly job calls `query()` with `CLAUDE_CODE_SYNC_PLUGIN_INSTALL` set. It passes neither a `canUseTool` callback nor `permissionPromptToolName`.

```typescript
import { query } from "@anthropic-ai/claude-agent-sdk";

for await (const message of query({ prompt: "Update the changelog" })) {
  if (message.type !== "system") continue;
  switch (message.subtype) {
    case "plugin_install":
      console.log(message.status, message.name ?? "", message.error ?? "");
      break;
    case "permission_denied":
      console.log(message.tool_name, message.decision_reason_type, message.message);
      break;
    case "session_writes_lost":
      console.log(message.error_code, message.lost);
      break;
  }
}
```

**Before the first turn**, `SDKPluginInstallMessage` events track marketplace plugin installation. The `started` and `completed` statuses surround the whole install. An `installed` or `failed` status refers to a single marketplace and includes `name`.

**During the turn**, suppose a tool call would have prompted for permission. With no callback and no prompt tool, the call is denied unless a `PermissionRequest` hook allows it, just as in a bare `-p` run. `SDKPermissionDeniedMessage` reports that denial as well as those Claude Code makes on its own; versions before v2.1.223 didn't emit it in runs without a callback. The event gives `tool_name`, the `tool_use_id` it answers, and the rejection `message` returned to the model. Optional fields are `agent_id` for a call from inside a subagent, `decision_reason_type` (such as `"rule"`, `"mode"`, `"classifier"` or `"asyncAgent"`) and a readable `decision_reason`.

**If storage fills up**, Claude Code v2.1.317 or later sends `SDKSessionWritesLostMessage`. A line reading `EDQUOT` with `["global_config"]` means changes to `~/.claude.json` weren't saved. The other possible values are `"ENOSPC"` for `error_code` and `"transcript"` in `lost`, with the optional `transcript_session_ids` naming the affected sessions. Space should be freed before the next night's run.